`scan_pending` is the temporary one of two scan codes in the Plugins API for Claude Enterprise organizations. It comes with status 409 while the version's `content_scan` reads `processing`, and the right response is to retry once the scan finishes. Its counterpart `scan_failed` comes with status 400 and means that the scan blocks the version, so it cannot be served. Choosing another version is one way forward.